**Working with user profiles from Rust**

Changing an existing user profile is a `POST` to `/v1/user_profiles/{user_profile_id}`, while a `GET` on that path reads it and a `DELETE` removes it. A `POST` to `/v1/user_profiles` makes a new one. Creating, reading and updating give back `UserProfile`; deleting gives back `DeletedUserProfile`; listing gives back `Page<UserProfile>`. The Anthropic Rust SDK collects these under `client.user_profiles()`.

```rust
client.user_profiles().create(p).await   // p: UserProfileCreateParams
client.user_profiles().retrieve(p).await // p: UserProfileRetrieveParams
client.user_profiles().update(p).await   // p: UserProfileUpdateParams
client.user_profiles().list(p).await     // p: UserProfileListParams
client.user_profiles().delete(p).await   // p: UserProfileDeleteParams
```